An insurance quoting startup's platform engineer planned to type a single uninstall command to remove the Helm release behind Claude's access to the rating engine. Stopping a Helm install of an MCP tunnel stack in Claude Enterprise takes a little more: scale the deployment to zero, wait for the gateway pods to be deleted, and only then uninstall.

```bash
kubectl -n mcp-tunnel scale deployment/mcp-tunnel --replicas=0
kubectl -n mcp-tunnel wait --for=delete pod --timeout=330s \
  -l app.kubernetes.io/instance=mcp-tunnel,app.kubernetes.io/component=gateway &&
  helm uninstall mcp-tunnel -n mcp-tunnel
```

The `&&` means the uninstall runs only when the wait succeeds within 330 seconds. On a timeout, look for a stuck pod with `kubectl -n mcp-tunnel get pods` before retrying. Run this on every install, in its own cluster context, replacing `mcp-tunnel` if the install has another name. The connectors must already be removed.